An Owner at a marketing agency entered her password on a phishing page. The agency has four Claude Enterprise MCP tunnels linking Claude to campaign and asset servers, and nothing suggests trouble on the hosts themselves. The developer who maintains them proposes archiving all four to be safe.

Archiving is permanent and means adding connectors again with new URLs. The compromise response is more selective when an Owner's account is the only thing that could be compromised. Each tunnel gets checked first. A tunnel is archived only if the check finds an unknown certificate or token on it, and the later steps of the response apply only to an archived tunnel.

If all four tunnels come up with nothing unknown, the response ends at that point, and the engineer who runs the tunnel stack is told so.